An operations team wants a dashboard for its server-alert triage bot, with one column for everything the model produced and another for the share that went to reasoning. The developer needs to know where those numbers live.

Both come with the Claude API response. Total output is `response.usage.output_tokens`. The thinking count sits one level deeper, at `response.usage.output_tokens_details.thinking_tokens`. In the Python SDK, the usual pattern confirms that the details object exists before reading from it:

```python
output = thinking = 0
output += response.usage.output_tokens
if details := response.usage.output_tokens_details:
    thinking += details.thinking_tokens
```

The `:=` operator assigns the object to `details` and tests it in one step, so `thinking` grows only when details are present. Inside a tool loop, the counters are set to zero once before the loop, and the remaining lines run after each request.